**Q: What do I need to track per engagement in a Zoom Contact Center integration?**

Three things, according to the Contact Center architecture in the partner-built Zoom plugin for Claude, found in Anthropic's knowledge-work-plugins repository. The plugin groups them in what it calls the Engagement State Layer, the second of its four layers:

- The current `engagementId`, which identifies the engagement in progress.
- The engagement status, one of `start`, `hold`, `resume`, or `end`.
- Engagement-scoped draft data, meaning draft content that belongs to a single engagement.

The same guidance treats `engagementId` as the primary state key, so status and drafts are organized by the engagement they belong to.